After updating Claude Code in VS Code, a student named Leo saw a time next to every message and found it distracting. He had also been wondering how to read a plugin marketplace's install command before letting it run.

Claude Code 2.1.290 (October 5, 2026) accounts for both in VS Code. It changed message timestamps to show by default. Leo can hide them by turning off the setting named Claude Code: Show Message Timestamps.

The same release added a way to review and run a plugin marketplace's install or update command from the Manage plugins dialog. Leo opens that dialog, reads the command the marketplace uses, and runs it from there once he is satisfied. This works for an update command as well as for an install command. Both changes were listed for Claude Code in VS Code.